Each way of acquiring an AI agent involves a trade-off. Building fully custom brings control and differentiation at the cost of significant engineering investment, while buying off the shelf offers a quick start but often too little customization for particular workflows or proprietary systems. Most organizations settle in the middle, keeping pre-built agents where they perform well and spending development effort only where customizing yields meaningful advantage. Anthropic's 2026 State of AI Agents Report gives this explanation for the dominance of hybrid development.